A supervising professor who has no intake form to hand over can still have client intake run in the Claude for Law School Clinics plugin, because a set of default questions exists for that case. Those default question sets sit in `client-intake/SKILL.md` under Step 2, and the `/client-intake` skill uses them if nothing was provided. In the other case, the professor supplies one or more forms, and at cold-start their content populates the plugin's practice-area intake templates.